Before a hotel's new automated phone assistant speaks to a single guest, front-desk supervisor Hana wants to know how it handles late arrivals, cancellations and confused callers. She does not want to find the weak spots through complaints.

The ThunderPhone connector for Claude supports testing a phone agent before it goes live. ThunderPhone is a voice AI platform whose agents answer and place real calls, and the connector works in the user's ThunderPhone workspace. Testing has three parts. The connector can generate test scenarios, run simulated calls against a draft agent, and return per-scenario results, so each situation can be read separately. Because the simulated calls run against the draft, Hana can study the results before deploying anything. The related tools include `generate_test_scenarios` and `create_test_scenario`.